A designer joining a project midway needs to learn who owns the onboarding redesign, when the old flow was retired, and what the company already knows about drop-off during signup. In Anthropic's enterprise-search plugin, the search-strategy skill assigns each of these a query type with its own strategy.

The question about ownership is a Person query ("Who's working on X?"), for which the skill directs Claude to search task assignments, message authors and document collaborators. The question about the date is a Temporal query ("When did X happen?"), which searches with a broad date range and looks for timestamps. The open-ended one is an Exploratory query ("What do we know about X?"), which searches broadly across all sources and then synthesizes what comes back.